A developer of a code-review tool wants Claude Opus 5.6 on her company's Azure account, but she finds no way to run that model on Azure's own infrastructure.

Claude in Microsoft Foundry has a second hosting option for this case, "Hosted on Anthropic", where the Anthropic-operated service runs on Anthropic infrastructure. It offers every Claude model available on Microsoft Foundry, while "Hosted on Azure" offers only some Opus, Sonnet and Haiku models. Claude Opus 5.6 (`claude-opus-5-6`) is hosted on Anthropic only. The option is recommended for workloads that need such models, or that need features available only when hosted on Anthropic.

The trade-off is the deployment type. Hosted on Anthropic supports Global Standard alone, and US Data Zone Standard is not offered. If she needed a US Data Zone deployment, she would have to choose a model hosted on Azure.